**Q: I created a Managed Agents session in Rust and want to send it an event. By analogy with the other resources I tried `events().create(...)`, but there's no such method.**

The method is named `send`. In the Anthropic Rust SDK, call `client.beta().sessions().events().send(EventSendParams)`. This beta method sends events to a session with `POST /v1/sessions/{session_id}/events`, and awaiting it returns `BetaManagedAgentsSendSessionEvents`.

```text
send(EventSendParams)
  POST /v1/sessions/{session_id}/events
  -> BetaManagedAgentsSendSessionEvents
```

The `events()` resource has three methods in total: `list`, `send` and `stream`. The `list` method shares the path `/v1/sessions/{session_id}/events` with `send`, but it uses `GET` to read events, whereas `send` uses `POST`.